**The bundled `claude-api` skill in Claude Code 2.1.271**

The `claude-api` skill is bundled with Claude Code, and version 2.1.271 updated it in two ways. The skill now enables `eager_input_streaming` on streaming custom tools. It also starts deliverable-shaped Managed Agents work with `user.define_outcome`. Both changes were part of a single update to the skill.